**The `compose` directory in the Claude Managed Agents release archive**

`compose` is the directory inside the self-hosted Claude Managed Agents release archive where the Docker Compose work happens. Unpack the archive and change into it, replacing `<archive>` with your archive's name without `.tar.gz`:

```bash
tar -xzf <archive>.tar.gz && cd <archive>/compose
```

Your umask affects the result. When it is stricter than `022`, the binaries lose execute permission for other users and the server container can't start them. The fix is to set the umask to `022` and extract again.